The `portfolio` command belongs to the private-equity vertical plugin in Anthropic's GitHub repository anthropics/financial-services, and it is defined in the file `plugins/vertical-plugins/private-equity/commands/portfolio.md`. Its front matter describes it in one line:

```
description: Review portfolio company performance
```

The body of the command tells Claude to load the `portfolio-monitoring` skill and then analyze how a portfolio company is performing against plan. That analysis covers three things: KPIs (key performance indicators), variances and red flags.